**Dynamic values inside a turn-scoped system message**

A turn-scoped system message (`clear_at: "next_user_message"`, Claude Messages API beta, header `mid-conversation-system-clear-at-2026-08-21`) may contain values that change, such as the time or a token count. It clears once a later user message exists, but it remains history, and its original text must be resent:

```json
{ "role": "system", "clear_at": "next_user_message", "content": "Time now: 14:02." }
```

Later requests still say `14:02` at that position. Regenerating the text, dropping the message or altering when it clears are all edits. On models with preserved thinking, such an edit makes every later thinking block fail the prefix check, and a 400 error can result.